An app owner in the Claude Platform OAuth beta might plan a cutoff: pick an amount, read a linked customer's figures on the Claude Console's User profiles page, and stop the customer's usage once the amount is reached. Don't build that. The figures on that page shouldn't be used to halt usage at a level that the owner selects. Stopping a linked customer's usage at a set amount is the job of the customer's own spend caps.